An MCP tunnel install that ran on a research preview token was never restricted by location through the organization's allowlist, but an install that uses a connect token is. Before migrating a research preview tunnel in Claude Enterprise, add an entry for each install that will use a connect token. The setting that needs the entry is the organization's IP allowlist, which covers connect tokens and not research preview tunnel tokens.